A public library's app has two features that worry its developer. Patrons post book reviews that others can read, and patrons also chat with a reading assistant built on Claude, which a few of them try to trick into ignoring its instructions. He assumes that one moderation design covers both.

Anthropic treats these as different tasks. Screening the book reviews is moderation of user-generated content within an application. Anthropic's content moderation guide focuses on that task, and the content moderation recipe in the Claude Cookbook, at https://platform.claude.com/cookbook/misc-building-moderation-filter, shows an example implementation using Claude. The assistant's chats are interactions with Claude itself, and the guidance for moderating those is "Mitigate jailbreaks and prompt injections". The developer splits the work accordingly: he uses the guide and the Cookbook recipe for the reviews, and the jailbreak and prompt injection guidance for the assistant.